A research coordinator preparing a Phase 3 drug trial knows her protocol must say what happens to leftover blood samples, who leads the study, and who watches participant safety, but she is unsure where each topic belongs. The clinical-trial-protocol skill in Anthropic's anthropics/healthcare GitHub repository includes a file that settles the order: `FDA-Clinical-Protocol-Template.md`. It is a suggested format for Phase 2 and 3 trials funded by the National Institutes of Health (NIH) and run under an FDA Investigational New Drug (IND) or Investigational Device Exemption (IDE) application.

Her three topics sit together. Section 10.1.4 is "Future Use of Stored Specimens and Data", Section 10.1.5 is "Key Roles and Study Governance", and Section 10.1.6 is "Safety Oversight". The template asks writers to include every section in the same order and to mark any that do not apply as not applicable.